`meetingNumber` is a Zoom Meeting SDK input with a strict format: it must contain digits only. The rule appears in the Meeting SDK Signature Playbook, a reference in the meeting-sdk skill of the partner-built Zoom plugin for Claude. A value that includes any non-digit character breaks this rule. The same playbook traces most "join failed" issues to signature generation or mismatched inputs.